**Redact a Memory Version (Amazon Bedrock, beta)**

Redact a Memory Version is a POST endpoint in the beta Claude API reference for Amazon Bedrock. It targets one memory version in one memory store, and its path finishes with `/redact`:

```
POST /anthropic/v1/memory_stores/{memory_store_id}/memory_versions/{memory_version_id}/redact
```

Here `{memory_store_id}` is the ID of the memory store and `{memory_version_id}` is the ID of the version to redact. Of the three Memory Versions operations documented for Amazon Bedrock, this is the only one that uses POST; the list and retrieve operations both use GET.